**Asking Claude for a React app or diagram while file creation is enabled**

There's no need to switch off Claude's code execution and file creation setting before requesting an SVG, a mermaid diagram, a markdown document, or an HTML or React app. Claude can still build these outputs, which the Claude apps call artifacts, while file creation is on. They are produced in Claude's computing environment, so the experience may differ slightly from what you are used to.